Gardeners chat with a plant-care app for a dozen turns, and its requests grow with each one. The developer wants a minimal Python pattern that sends the instructions once.

Message threads (beta on the Claude API) keep the conversation on the server briefly. The first request creates the thread. The second repeats `model`, `cache_control` and `betas`, sends `max_tokens`, omits `system` and `tools`, and points at the first response's `id`.

```python
client = anthropic.Anthropic()

first = client.beta.messages.create(
    model="claude-opus-5-6",
    max_tokens=1024,
    cache_control={"type": "ephemeral"},
    system="You advise home gardeners.",
    messages=[{"role": "user", "content": "My basil is wilting."}],
    thread={"type": "create"},
    betas=["message-threads-2026-08-12"],
)

second = client.beta.messages.create(
    model="claude-opus-5-6",
    max_tokens=1024,
    cache_control={"type": "ephemeral"},
    messages=[{"role": "user", "content": "It sits on a north windowsill."}],
    thread={"type": "continue", "previous_message_id": first.id},
    betas=["message-threads-2026-08-12"],
)
```

Only the new user message goes out on turn 2. A third turn would continue from `second.id`.